The event stream in Claude Managed Agents carries events of several types. Beyond knowing those types, a developer who consumes it has three topics to handle: stream-first ordering, reconnecting together with deduplicating events, and steering patterns. The stream is also the final step of the minimal end-to-end code path, which runs from agent to environment to session to stream.